Does your code want to read streaming events on its own, or only receive Claude's whole message? For a long-running Messages request in the Anthropic TypeScript SDK, the answer picks the streaming style. Handling the events yourself calls for the `stream: true` parameter, shown below. Wanting the complete message points to the `client.messages.stream()` helper, followed by a call to `finalMessage()`.

```typescript
const stream = await client.messages.create({
  max_tokens: 30000,
  messages: [{ role: "user", content: "Hello, Claude" }],
  model: "claude-opus-5-6",
  stream: true
});
```